Updates to installed community legal skills get the same security posture as first installs in Anthropic's Legal Builder Hub plugin (`claude-for-legal` repository). Versions are pinned by commit SHA instead of by a mutable tag, the user sees the whole diff with any hook and MCP changes included, and every update needs its own explicit approval. The README's security discussion says no auto-apply mode exists. The command that checks for these updates is `/legal-builder-hub:auto-updater`.